Zero data retention (ZDR) and HIPAA readiness both list Claude's web search tool on `/v1/messages` as eligible, and for ZDR, restrictions apply to Covered Models. The tool version creates an exception. `web_search_20260209` and later versions use dynamic filtering, in which Claude runs code to filter results, and for that reason they are not eligible by default for Legacy ZDR, EFS ZDR or HIPAA readiness. Dynamic filtering is turned off with this setting on the tool:

```json
"allowed_callers": ["direct"]
```